**Request spans and turn spans: the two units of a session trace**

Request spans and turn spans are how OpenTelemetry tracing lays out a Claude Managed Agents session. Each Sessions API request gets a span, and each agent turn gets a turn span. A turn span contains a span for every model request and every outcome evaluation. It also contains a span for each tool that the API runs, apart from the exceptions listed under the tool span in the OpenTelemetry span reference.